**Troubleshooting blank video in a Zoom Video SDK for Web app**

The partner-built Zoom plugin for Claude, kept in Anthropic's `anthropics/knowledge-work-plugins` GitHub repository, contains a skill named `video-sdk/web`. It covers the Zoom Video SDK for Web, a JavaScript library for custom video sessions in the browser. The skill's documentation is based on version v2.3.x of that SDK, so its troubleshooting advice describes that release line.

When video does not appear, the skill gives two instructions: use `attachVideo()` and check events.

1. **Look at which rendering method the app calls.** If the code relies on `renderVideo()` and that call isn't working, switch to `attachVideo()`. The skill marks `renderVideo()` as deprecated. According to the skill, `attachVideo()` returns a VideoPlayer element, which the app appends to the DOM.
2. **Confirm that the app listens for SDK events.** The skill describes the SDK as event-driven and says an app must listen for events to render participant videos. It names `peer-video-state-change`, `user-added` and `user-removed` as key events.
3. **Handle people who were already in the session.** When a user joins mid-session, existing participants' videos won't render automatically. The skill says to iterate `getAllUser()` manually and call `attachVideo()`.

Both the "Video not showing" and "renderVideo() doesn't work" entries in the skill's quick reference point to the same document, `examples/video-rendering.md`.

For a broader check of an integration, the skill also ships `RUNBOOK.md`, listed under Operations as a 5-minute preflight and debugging checklist.